Mounting a memory store, naming vaults or choosing an agent version are all optional when code starts a Managed Agents session from Terraform outputs; they correspond to `resources`, `vault_ids` and `version`. Identifying the agent and its environment is not optional. With Anthropic's Terraform provider, the configuration must therefore output two values in every case: the agent's `id` and the `environment_id`.